**Fewer usage-endpoint calls and no repeated prompt after a restart**

One minute is the window within which a reading of plan usage can be reused on a single machine, so that editor windows and non-interactive sessions do not each make their own call to the usage endpoint. Separately, if a container restarts while a permission prompt in a hosted session is still unanswered, the prompt is kept up and the question is not asked a second time. These two behaviors came with Claude Code 2.1.275.